**Q: Cron job from years ago has `claude-3-haiku-20240307` hardcoded. What are my Haiku options on the Claude API now?**

That ID is Claude Haiku 3, which retired on Apr 20, 2026. Claude Haiku 3.5 is no fallback either, as it retired on Feb 19, 2026. The suggested replacement for both is Claude Haiku 5.5, `claude-haiku-5-5`. If you specifically need the previous generation, Claude Haiku 4.5 is still served under the ID `claude-haiku-4-5`, with a 200K context window and 64K max output. The retirement dates apply to the Claude API, Claude Platform on AWS, Claude Models on Google Cloud (Anthropic managed) and Microsoft Foundry, whereas Amazon Bedrock and Claude Models on Google Cloud (Google managed) decide their own schedules.